Tomasz maintains dashboards for a retailer that runs Claude for M365 through an LLM gateway. He wants to tag the add-in's traces with the group "Sales, Nordics", and he wants the service to appear under a house name instead of `office-agent`.

Both jobs go through `otlp_resource_attributes`, the key that adds attributes to the OpenTelemetry resource of every span and log record sent to his collector. Its value is one string of comma-separated `key=value` pairs. A value cannot contain a comma, so the group name needs another spelling. The add-in ignores a pair whose key or value is empty.

Renaming works because a custom key that the add-in already sets, such as `service.name`, replaces the add-in's value:

```text
service.name=claude-office,team.name=sales-nordics
```

The key is delivered through a manifest, ID token claims or a bootstrap endpoint, and it is ignored when users sign in with a Claude account.